Rebuilding a complete thinking block from a Claude Messages API stream takes more than the opening event, since that event holds only empty strings for the reasoning text and for the signature. A direct HTTP client gathers the text from each `thinking_delta`, some of which can be empty. It then picks up the integrity signature from one more delta that comes immediately before the block's `content_block_stop`:

```sse
event: content_block_delta
data: {"type": "content_block_delta", "index": 0, "delta": {"type": "signature_delta", "signature": "EqQBCgIYAhIM1gbcDa9GJwZA2b3hGgxBdjrkzLoky3dl1pkiMOYds..."}}
```

This delta type is called `signature_delta`.